Error results that your code never sent can appear on calls in a Claude Managed Agents session with async tools (beta, header `managed-agents-2026-04-01`). The server may have closed the call, for example at an interrupt. A denied call receives an error result too, as does a built-in or MCP call that fails. If the call's work must not continue, stop it in your own code.